On-call rotations at a flood-sensor company sometimes pull in an engineer from another team. That engineer is already in the Claude Console organization but has no access to the workspace for the alert summarizer, and an admin has been fixing this by hand each time.

The Admin API can grant workspace access from the rotation script. In Python, the workspace ID goes first, followed by the user and the role to hold in that workspace:

```python
client = anthropic.Anthropic()

member = client.organization.workspaces.members.add(
    "wrkspc_01JwQvzr7rXLA5AGx3HKfFUJ",
    user_id="user_01WxYzAbCdEfGhJkMnPqRsTu",
    workspace_role="workspace_developer",
)

print(f"user_id: {member.user_id}")
print(f"workspace_role: {member.workspace_role}")
```

The returned member carries `user_id` and `workspace_role`, which the script can post as confirmation. For a Claude Console organization, the call sends an access token from `ANTHROPIC_AUTH_TOKEN`. Leave `ANTHROPIC_API_KEY` unset, since the SDK sends the key when both variables are present.